**Is there any real difference between "never delete files" and "ask first" for Claude Fable 5.2? They feel equivalent to me.**

The difference is large. Claude Fable 5.2 treats an instruction containing "never" as absolute, so "never delete files" reads as a ban with no exceptions, and approval isn't part of it. If you want the model to keep responsibility over deletion, spell out the exception in the rule itself:

```text
ask for approval before deleting files
```

Check your agent's memory, notes and instruction files for other "never" rules that were meant as "check with me," and reword them the same way, being specific about which actions you want double-checked. Your application should still keep its own confirmation step for risky or irreversible actions.